**Telling the agent's replies from the user's messages**

In a page of events from `GET /v1/sessions/{session_id}/events` (List Events, Claude Managed Agents beta), a reply from the agent looks structurally like a `user.message` event. Both have `id`, `processed_at` and a `content` array; the reply's array holds text blocks such as `{"type": "text", "text": "Let me look up order #1234 for you."}`. The field that distinguishes them is the event's `type`, and for the agent's reply its value is `"agent.message"`.